If Claude Code still shows "Your organization has disabled API key authentication" after you signed in with your claude.ai account, a key is probably still arriving from a higher-ranked source. An environment variable such as `ANTHROPIC_API_KEY`, or the `apiKeyHelper` setting in `settings.json`, wins over the saved sign-in. Remove whichever one supplies the key, since Claude Code's authentication precedence places both of them ahead of `/login`.